**I only mistyped the domain when installing our Claude Enterprise MCP tunnel. Do I really have to compare CA fingerprints and revoke things on some other tunnel?**

Only if another tunnel, the "wrong tunnel", came into play. That is the case when any of these is true:

- Your install, or a host you added to it, used that tunnel's ID or tokens.
- Setup ran for that tunnel.
- That tunnel lists your install's certificate authority (CA).

If none of them holds, skip both the fingerprint comparison and the revocation on the wrong tunnel. You still have an Owner revoke the setup tokens you got for the correct tunnel, since that part of the cleanup is unconditional. Research preview tunnels follow these steps only from release 3.0.0 onward.